Ingrid teaches a coding bootcamp, where her students use different lower-ranked models in Claude Code. They keep asking which model they can add to check their plans.

The feature is the advisor tool, a second model that Claude consults during a task. It is deprecated, and Anthropic recommends choosing a single strong model with `/model` instead. While it's in use, the accepted advisors depend on the main model:

- **Haiku 4.5 or Sonnet 4.6:** Fable, Opus, Sonnet or Haiku 5.5.
- **Opus 4.6:** Fable, Opus, Sonnet 5 or later, or Haiku 5.5.
- **Sonnet 5 or Haiku 5.5:** Fable, Opus 4.7 or later, Sonnet 5 or later, or Haiku 5.5.

A student on Sonnet 5 therefore can't use Opus 4.6 as advisor, although one on Sonnet 4.6 can. Haiku 5.5 in either role requires Claude Code v2.1.293 or later, and Fable models require Fable access.